Hamid manages releases and wants his agent to halt, with an explanation, whenever a freeze marker file exists in the project. Until now he has killed the process by hand, which leaves no message behind.

A hook in the Python Agent SDK (`claude-agent-sdk`) can signal this through its return value. The synchronous return type, `SyncHookJSONOutput`, has three optional control fields. `continue_` says whether to proceed and defaults to `True`. `stopReason` is the message used when continue is `False`. The third, `suppressOutput`, has no effect, so Hamid gains nothing by setting it. His callback returns the first two together.

```python
import os
from typing import Any
from claude_agent_sdk import HookContext


async def respect_freeze(
    input_data: dict[str, Any], tool_use_id: str | None, context: HookContext
) -> dict[str, Any]:
    if os.path.exists(os.path.join(input_data["cwd"], "FREEZE")):
        return {"continue_": False, "stopReason": "Release freeze in effect"}
    return {}
```